Spending tokens on the requested task matters more than cutting the total token count. That view of efficiency, in which the question is where tokens go and not how few are used, frames a guide to running Claude Code sessions. The guide covers what decides the price of a token and what decides how many tokens a session sends. Lydia Hallie wrote it, and Anthropic published it on August 14, 2026, under the title "Maximizing the value of your Claude Code sessions."